Three details change from one migration to the next when a team maps its dependencies: how the codebase declares them, which boundary the target language groups files into, and which model checks the result. The third is not a free choice, because the Model plan approved at the feasibility gate already fixes it. In the Claude Code Migration Kit these appear as `[your dependency mechanism]`, `[crate / package / module]` and `[reviewer model]`, the placeholders of `prompts/01-dependency-map.md`.